The head of formulation at a for-profit cosmetics company has seen academic friends share projects and search research databases with an AI tool on a special researcher deal. His company can't qualify, and he assumes those features are out of reach.

They are available to him at a different price. Anthropic's Claude Team plan for scientists is meant for principal investigators or equivalent at accredited universities and nonprofit research institutes. For people at for-profit organizations, or anyone who doesn't meet those eligibility criteria, Anthropic says Claude Team and Claude Enterprise offer the same capabilities at standard pricing.

He has two ways to pick between them. He can compare the plans himself at claude.com/pricing, or he can contact Anthropic's sales team for help choosing the right fit.